An IT lead at a regional nonprofit has been asked to review a new email add-on before staff use it with Claude, and she wants a plain inventory of what it lets an agent do. The add-on is AgentMail, a Claude marketplace connector that gives AI agents their own email inboxes. It exposes its key capabilities over MCP in six groups: inboxes, messages, threads, search, drafts and attachments. Inboxes covers creating and managing agent mailboxes. Messages covers sending, replying, forwarding, listing and updating. Threads covers whole conversations. Search is full-text, across threads and messages. Drafts can be written, edited, scheduled, sent and deleted. Attachments are retrieved by ID, with text extraction for PDF and DOCX. Those six headings give her the outline for her review notes.